# Reading Inference hooks records in the Activity Feed

Security analysts who ingest an organization's Activity Feed into a SIEM can interpret Inference hooks entries by relating them to the exchange underneath. Inference hooks, which are limited to Claude Enterprise organizations, send the content chosen for checking to an AI security server and wait for its verdict, allow or deny. That server is the piece a developer builds for the integration, and it must conform to the request and verdict schemas that Inference hooks specify.

**A denial** means the exchange finished with a deny. The record carries identifiers for joining it to the matching record in the organization's own system.

**A request that proceeded without inspection** means no verdict could be obtained. It is recorded only while **Enforce verdicts** is on and **Mode** is **Allow the request**. The reason is one of three values:

- `endpoint_timeout`
- `endpoint_error`, for any other problem calling the AI security server
- `internal_error`, for a failure on Anthropic's side

Under **Block the request** or **Shadow mode**, failed requests get no individual record.

**`inference_hooks_circuit_breaker_tripped`** means sustained server failures stopped enforcement. Each trip produces one activity, and recording it requires the Compliance API to be enabled. No per-request Inference hooks activities appear while the breaker is tripped, and automatic recovery is never recorded.

**File entries** come from file checks, a beta capability of Inference hooks that covers uploaded files. Denied files are recorded, as are files that proceeded because no verdict was obtained. Such an entry states that it concerned a file and holds no other file data. Three cases leave no entry: a file refused for its size, a file refused with no verdict, and a file that proceeds because Anthropic can't read whether the organization may use Inference hooks.